**A `400` `invalid_request_error` on a request made for an end customer**

If a request made on behalf of an end customer comes back as a `400` with type `invalid_request_error`, the customer's user profile ID may have been rejected, for example because it is malformed. That ID is the `uprof_` value identifying the customer to Anthropic. Microsoft Foundry deployments hosted on Anthropic, Claude Models on Google Cloud (Anthropic managed), Claude Platform on AWS, and the Claude API all respond this way, since each applies the user profile ID check to every request.